A freelance recruiter wants to know which private companies in her region might be worth approaching. She has never written a database query, and she does not know which filters or data fields would narrow things down.

Crunchbase MCP, Crunchbase's listing in the Claude marketplace for private market data, is meant to be queried in plain English. Crunchbase says it requires no code and no technical training. The recruiter types her question as an ordinary sentence, and Crunchbase says it works out the filters, fields and connections she might not have known to ask for, then returns a complete, sourced answer. That removes the step she was stuck on, which was translating her question into search settings. Crunchbase also contrasts its product with other MCP servers, claiming that most of them offer only raw search and list data. That comparison is Crunchbase's own claim.